**Chicken-and-egg problem: my tenant usage key request fails with `too_many_organizations`, so I'm told to list organization IDs, but I normally get those IDs from the API response. Where else can I find them?**

Look in the tenant admin portal of Claude for Government. Its **Organizations** page shows the ID of each active organization. Copy the IDs from there into the `organization_ids[]` parameter, up to 100 of them, and send the Analytics API request again. The `too_many_organizations` code is a 400 error that a tenant usage key (a beta key for reading usage and estimated cost across organizations) gets when a request covers more than 500 organizations. Organizations that you leave out of `organization_ids[]` are dropped from the response with no error.